Olu, the identity administrator for a regional hospital group's IT department, created a fresh app registration in Microsoft Entra for the Claude Desktop rollout. On the test machine the login stops with `AADSTS500011` and the words "resource principal not found". He rechecks the client ID and finds no typo.

The login in question is Claude Desktop's bootstrap sign-in, which obtains a token for the bootstrap server, the organization's HTTPS endpoint that returns per-user configuration. For this error the likely explanation is that the app registration lacks an Application ID URI.

Olu opens the registration in Entra, goes to **Expose an API**, and sets an Application ID URI there. He then opens Claude Desktop on the test device and signs in again to confirm that the settings from the server apply.